A technical writer editing the authorization page of the Model Context Protocol (MCP) specification wants readers to discover related optional features, and her first draft pastes in several paragraphs from them. SEP-2133, the MCP extensions proposal created 2025-01-21 and now Final, points to a different approach. The core specification MAY link to relevant extensions, and the authorization page linking to ext-auth extensions is the example given. Those references MUST be clearly advertised as optional extensions, and they SHOULD be links only, with no copied specification text. She replaces the pasted paragraphs with links labeled as optional. For general discovery, SEP-2133 also planned a new page at modelcontextprotocol.io/extensions, described then as still to be created, linking to each extension's specification. The current specification reflects any changes made after SEP-2133 was finalized.